A recipe-app team enriches its Claude event log with a city lookup based on each event's network address. For some events about stored memories the lookup fails, since the address is all zeros. One developer proposes tagging these rows as "done automatically by Anthropic."

That tag would be unsupported. In the Compliance API Activity Feed, four memory activity types can carry an `ip_address` of `0.0.0.0`:

- `platform_memory_store_created`
- `platform_memory_created`
- `platform_memory_updated`
- `platform_memory_deleted`

On these types the value has one meaning: no client address was recorded. It reveals nothing about whether the user or Anthropic performed the action. The enrichment step should skip the city lookup when it sees `0.0.0.0` on one of these four activities, display the location as unknown, and leave the question of who acted unanswered by that field.